Knowledge-intensive tasks in which consistency and oversight matter make up one category of work that T. Rowe Price brings to Claude. The September 10, 2026 announcement from the investment firm and Anthropic calls this category multi-step processes. It is work done by teams within the firm's investment process, and the product those teams use for it is Claude Cowork.